**In what situation is Enterprise Frontier Safeguards the option to pick, and what comes with it?**

Enterprise Frontier Safeguards (EFS, in beta) fits an eligible organization that wants Claude's most capable models but needs Sealed Safety Data to stay in its own cloud account. Sealed Safety Data means the prompts, responses, and model reasoning, encrypted in Anthropic's format.

Two components come together in EFS. The first is customer-owned storage, a bucket of yours that receives the Sealed Safety Data. The second is review by your own team of Safety Cases, the flagged cases that automated safety monitoring finds. EFS includes both of them.